`/review` is a skill that ships with the Commercial Legal plugin for Claude Cowork. It takes a vendor agreement, NDA or SaaS subscription, walks it against the team's contract playbook, flags the places where it deviates, and drafts redlines. Installing the plugin is optional. When an admin manages plugins and Commercial Legal isn't available yet, a user can skip it and give Claude a plain prompt asking for a clause-by-clause review against the playbook.